A Claude organization that has run out of usage credits to spend gets no new starts from Claude Code's PR Steward. Either adding usage credits or raising the limit on the **Usage** page in **Organization settings** fixes this. An admin who has only the Claude Ship Admin permission asks an Owner to add the credits. The state is visible at **Organization settings > Claude Ship**, where the page reads **Steward cannot start on pull requests**.